**How do I delete a Zoom meeting through the REST API, and can I control whether hosts get notified?**

The meeting-automation guide in the partner-built Zoom plugin for Claude (anthropics/knowledge-work-plugins repository) sends an HTTP DELETE to `https://api.zoom.us/v2/meetings/{meetingId}` with an `Authorization: Bearer {accessToken}` header. Its `deleteMeeting` example, written with the `axios` HTTP client, takes a `notifyHosts` flag and passes it as the `schedule_for_reminder` query parameter. In that example the flag defaults to `true`, so you pass `false` explicitly to turn it off.

```javascript
async function deleteMeeting(meetingId, notifyHosts = true) {
  await axios.delete(
    `https://api.zoom.us/v2/meetings/${meetingId}?schedule_for_reminder=${notifyHosts}`,
    { headers: { 'Authorization': `Bearer ${accessToken}` }}
  );
}
```